Fixing a Claude Messages API request to one version of an Agent Skill (a folder of instructions, scripts, and resources) starts with knowing who supplied the Skill. If a developer uploaded it as a custom Skill, the pin is a version ID, for example `skver_01AbCdEfGhIjKlMnOpQrStUv`. If Anthropic pre-built it, the pin is a date, for example `20251013`. The value goes in the optional `version` field of the entry in `container.skills`, a field that also accepts `latest` for either source.